At a coding bootcamp, a Python portal asks a Claude agent to look over each student's login code when they press submit. The instruction never varies, and the instructor wants it delivered as the conversation opens.

Claude Managed Agents supports this with the `initial_events` argument of the Python SDK's `client.beta.sessions.create`. The call references an agent and an environment (the template for the agent's container) that already exist:

```python
session = client.beta.sessions.create(
    agent=AGENT_ID,
    environment_id=ENVIRONMENT_ID,
    initial_events=[
        {"type": "user.message", "content": [{"type": "text", "text": "Review the auth module."}]},
    ],
)
```

The nesting has two levels. `initial_events` is a list of events, and each message's `content` is a list of content blocks, here a single `text` block. Because the array is non-empty, the session is created in `running` and the review begins with this call.